Clinician review of every output, validated directly against the underlying patient data, is how one Claude-powered patient-screening platform keeps humans in charge of care. "Human oversight is built into the system by design," said Justin Norden, MD, who also emphasized that the system makes no fully automated clinical decisions. Norden was describing the platform of the company he co-founded, Qualified Health, in Anthropic's customer story on its work with the University of Texas System.